**So once the SEP is accepted, the MCP File Uploads Working Group is done?**

Acceptance is only one of four success criteria set for this Model Context Protocol (MCP) group. The full list is:

- An accepted SEP (spec proposal) that defines the file input descriptor and the wire encoding.
- Reference implementations in at least two Tier-1 SDKs. The TypeScript SDK is the first one planned, and a second Tier-1 SDK follows.
- At least one production host that renders a native file picker from the descriptor.
- Conformance test coverage for the new schema keyword.

The proposal in progress, SEP-2356, had Draft status as of 2026-10-21.